**Checking that an external key is set up properly**

*Terse version: customer-managed encryption key, Anthropic org. How do I register it and then test it from code?*

Use `create` and then `validate`. In the Claude Admin API, customer-managed encryption keys (CMEK) are represented as external keys at `/v1/organizations/external_keys`. The Python SDK accessor is `client.beta.organization.external_keys`, and those are its two methods. TypeScript spells the accessor `externalKeys`. SDK releases from August 26, 2026 on include the Admin API.

External keys have no listed `ant` CLI command, unlike members, invites or workspaces, so plan on an SDK or raw HTTP. With curl, send an `anthropic-version` header such as `2026-10-21` on each request. Attaching the key to a workspace is a separate step, done through `client.beta.organization.workspaces.update`.